**Q: Quoting a big JSON blob for `--agents` in my shell is painful. Last time I tried giving Claude Code a filename, it called it invalid JSON. Is inline the only option?**

Not anymore, provided you run non-interactively. With `--print` (`-p`), the `--agents` flag also accepts the path to a JSON file in place of the inline object:

```bash
claude -p --agents ./agents.json "<task>"
```

What you saw matches versions before v2.1.281, where `--agents` accepted only inline JSON and treated a file path as invalid JSON. Two conditions apply to the file form. It works only with `--print`, so an interactive session still needs inline JSON. Its contents are also checked on every launch, including with `--resume` or `--continue`.